**What problem does Anthropic say Claude for Financial Advisors is meant to address?**

The problem is time spent around client meetings rather than in them. On its page for the webinar "Inside Claude for Financial Advisors," Anthropic claims that most advisors spend more of their week getting ready for client meetings and following up on them than sitting with clients. The page illustrates this with a single client review, which it says can mean pulling from the CRM (customer relationship management system), the custodian, portfolio reporting, the financial plan and the last meeting's notes. After that, the advisor logs every follow-up by hand. Claude for Financial Advisors offers ready-made workflows for meeting prep, follow-ups, CRM updates and compliance checks.